**Can a Claude Managed Agents agent reply to my messages while one of its tools is still running? I heard there's a switch, and I assume flipping it doesn't touch my client code.**

The switch exists, but it does affect your client. The feature is async tools in Claude Managed Agents (beta), which lets the agent keep working and respond to messages while its tool calls run. You turn it on when creating the session by setting `async_tools` to this object:

```json
{"type": "enabled"}
```

The field is `asyncTools` in Java and PHP, and `AsyncTools` in C# and Go. Enabling it changes how your client answers tool calls, so read the guide Async tools in Claude Managed Agents before you turn it on.